A backend developer named Tunde spends an afternoon refactoring with Claude Code and is stopped partway through, even though nothing is wrong with his repository. His sister, who only chats with Claude about recipes, once got stopped in the same way. Both reached a Claude usage limit. The limit works like a "conversation budget" for a specific time period. For someone chatting, the budget determines how many messages can be sent to Claude. For someone coding, it determines how long they can work with Claude Code. Once the budget is spent, the person has to wait for the limit to reset before continuing. Tunde can open Settings > Usage at claude.ai/settings/usage to see how much of his current session he has used and how much time remains.